Separating what a Claude API workload spends on thinking from the rest of its output does not have to be guesswork. Some responses report that count themselves, and an application that logs usage per request then has a direct meter across a representative day of traffic. The direct reading is possible only where the response includes the value. The field to look for is `usage.output_tokens_details.thinking_tokens`.